**Q: How solid is the data behind the Opus-plus-Fable advisor result for coding, and what did it show against plain Claude Opus 5.5?**

It had a sizable sample. On September 19 to 20, 2026, Anthropic ran a Claude Opus 5.5 executor at `high` effort, able to consult the released Claude Fable 5.1 as an advisor, on its internal agentic-coding benchmark of 370 repository tasks. Each task got five attempts. One task failed its setup check, which left 1,845 scored attempts.

The pairing scored 90.1% at $2.92 USD per attempt. Claude Opus 5.5 alone at its default effort, `medium`, scored 86.6% at $0.84 USD. The difference is 3.5 points for about 3.5 times the money.

Keep in mind that this comparison changes two things together: it adds the advisor and also raises the executor from `medium` to `high`.